The draft preservation notice is approved, and a legal assistant at a shipping company checks the custodians' inboxes with a few phone calls. Nobody has received anything.

That is expected. The `legal-hold` skill in the litigation-legal plugin of Anthropic's claude-for-legal repository does not send the notice. It drafts a .docx file, and the user sends it by email per house convention. For a first issuance, the file is written here, where `[slug]` is the matter's short identifier:

```
~/.claude/plugins/config/claude-for-legal/litigation-legal/matters/[slug]/legal-hold-v1.docx
```

The skill mentions direct sending only as a future integration: a Gmail/O365 MCP server, a connection to those email services, could send the notice directly after user review. As the skill stands, the assistant has to get the attorney-approved document emailed to the custodians.